A bakery owner, Priya, wants Claude's help choosing a point-of-sale vendor. She has been copying paragraphs out of each proposal and pasting them into the message box, which is slow and scrambles the price tables. She can give Claude the files themselves instead. The chat with Claude offers two ways to do it: click the (+) button in the chat and upload the files, or drag them directly into the conversation. Either route provides the vendor proposals as context, which Claude uses to compare terms and carry out its analysis. Once the proposals are attached, Priya writes what matters for her decision, for example fees and support options, and asks Claude for a side-by-side comparison spreadsheet.